`ANTHROPIC_MODEL`, `DISABLE_PROMPT_CACHING` and `CLAUDE_CODE_EFFORT_LEVEL` are model selection and behavior variables, and Claude Code applies them without its security approval dialog when they arrive in the `env` block of server-managed settings. Server-managed settings are configuration that Owners on Claude for Teams and Claude for Enterprise plans deliver from claude.ai. The same treatment covers feature and command toggles, terminal UI and accessibility options, and numeric limits, budgets and timeouts. Context window and compaction variables such as `DISABLE_AUTO_COMPACT` also skip the dialog, with one exception: `CLAUDE_CODE_DISABLE_1M_CONTEXT`.